**One of my matters got no status email this week from /oc-status. How do I find out why it was left out, and why the others were picked?**

Open the run's `_summary.md`. The template used by the `/oc-status` skill in Anthropic's litigation-legal plugin (claude-for-legal repository) has two tables that answer this. "Drafted for" lists each matter with its OC lead (the lead outside counsel), the date it was last updated, and the reason for inclusion: stale, upcoming deadline, `--all` or `--slug`. "Skipped" lists each matter left out and why. One reason is a recent update, shown with the last-touched date. Another is that the log has no outside counsel email, which you fix by running `/matter-update [slug]` for that matter.